**Running the quickstart where token streaming is unavailable**

An organization may lack session streaming, or the installed `@anthropic-ai/sdk` may not support the `event_deltas` param that streams previews of a message. The Chat SDK × Claude Managed Agents quickstart in anthropics/claude-quickstarts still works under those conditions without a separate branch of code. Its one event loop receives nothing but buffered events and posts every message whole, which is exactly how it behaved before streaming. The quickstart keeps this as a degraded path and sums it up as "No previews must mean no change."